**Q: I've wired a pile of MCP servers into my Claude Agent SDK agent. As I understand it, every tool definition sits in the context window on every turn unless I switch on some optimization. Which setting is that?**

The feature is MCP tool search, and you don't have to switch it on, because it is enabled by default. The problem you describe is real: with many MCP tools configured, their definitions can take up a significant portion of the context window. Tool search deals with it by withholding tool definitions from context and loading only those Claude needs for each turn. A server with `alwaysLoad: true` in its config is exempt from that deferral, so its tools come at full schema on the first turn.